**Troubleshooting: prompt caching is on, but Claude API requests never read from the cache**

*Symptom.* A TypeScript service calls `client.messages.create` repeatedly with `cache_control: { type: "ephemeral" }` and what looks like the same prompt prefix. No error appears, yet the expected savings are missing.

*Confirm it.* Log the usage fields after each call:

```typescript
const u = response.usage;
console.log({
  written: u.cache_creation_input_tokens,
  read: u.cache_read_input_tokens,
  uncached: u.input_tokens,
});
```

The first value counts tokens stored in the cache, the second counts tokens the cache supplied, and the third counts tokens processed without caching. A `read` value stuck at zero across the repeats confirms the problem.

*Cause.* A silent invalidator is changing the prefix. The cache matches on the prefix byte for byte, so a small difference is enough. Check for these:

- a timestamp from `Date.now()` in the system prompt
- a UUID in the system prompt
- non-deterministic key ordering
- a tool set that differs between requests

This system prompt, for example, changes whenever the clock value does:

```typescript
system: `You are an expert on this large document... Time: ${Date.now()}`,
```

*Fix.* Remove the changing value from the prefix:

```typescript
system: "You are an expert on this large document...",
```

Send the request again a few times and watch for `cache_read_input_tokens` to rise above zero.

*Why it matters for cost.* Cache writes are billed at roughly 1.25x, and uncached input is billed at the full rate. Only cache reads are discounted, at a price that depends on the model. A service that writes to the cache and never reads from it pays the write premium and collects no discount.